**The claude-api skill's cost guide and Anthropic's live page give different numbers. Which wins?**

For measured figures, the live page. Per-model cost figures for Claude change with each model release, so a number quoted in the skill's cost guide can differ from the current one. Fetch Anthropic's Pricing and Cost Optimization pages before sizing any saving. In the `/claude-api cost-optimize` workflow this is a required step, not background reading. Wherever a fetched page differs from a measured figure the guide quotes, use the page's value. Even the current measurements give direction and rough size rather than a guarantee, so confirm the saving by validating it on your own project.